A new Claude Code worktree starts as a fresh checkout, and gitignored files like `.env` are not in it. To have Claude Code copy the ones you need into each worktree it creates, name them in a `.worktreeinclude` file placed at the root of the repository and written in `.gitignore` syntax:

```text
.env
.env.local
config/dev-credentials.json
```

Because the copy happens once per worktree, large entries are costly: putting `node_modules` on the list means every worktree gets a complete copy, so stick to small files.